After account and contact research, the weekly-prep-brief skill in the Common Room plugin adds a recency check for each company. The check is secondary to the Common Room data. Claude searches `"[company name]" news` for the last 7 days and, for executive attendees, searches their name for recent posts or interviews. Only noteworthy findings go into the brief, such as funding, leadership changes or major press.